**A deleted background session can still be resumed**

Removing a background session in Claude Code doesn't erase the conversation it held. The transcript file that recorded it survives on disk, and `claude --resume` continues to offer it. If you expected the history to vanish with the session, keep this behavior in mind: the command that deletes the background session but keeps its transcript is `claude rm <id>`.